**One agent per file, 1,200 files**

A workflow that tries to start a separate agent for each of 1,200 files in a single run won't get through them in Claude Managed Agents (beta). The workflow, a program the agent writes, may start at most 1,000 agents over the whole run. The thread count alone doesn't reveal the agent count, as a failed agent can be run again on a new thread and push threads above 1,000. When the workflow asks for agent 1,001, the server declines to start it and ends the run with `thread_limit_error`.